**What does a single invite look like when I list them through the Claude API? I want to know if I can see who sent it and when it expires.**

Both appear in the example response for List Invites (`GET /v1/organizations/invites`), where an entry in `data` looks like this:

```json
{
  "id": "invite_015gWxCN9Hfg2QhZwTK7Mdeu",
  "accepted_at": "2019-12-27T18:11:19.117Z",
  "created_by": {
    "type": "user_actor",
    "user_id": "user_01WxYzAbCdEfGhJkMnPqRsTu"
  },
  "email": "user@example.com",
  "expires_at": "2024-11-20T23:58:27.427722Z",
  "invited_at": "2024-10-30T23:58:27.427722Z",
  "rbac_group_ids": [
    "string"
  ],
  "role": "admin",
  "status": "pending",
  "type": "invite"
}
```

In that example, `created_by` holds a `type` of `"user_actor"` and a `user_id`, and `expires_at` holds a timestamp. The remaining fields are `id`, `accepted_at`, `email`, `invited_at`, `rbac_group_ids`, `role`, `status` and `type`, whose value is `"invite"`.